**Sessions that bypass the Agent Proxy because of an old `claude`**

Sessions on a self-hosted runner can connect directly, with no error shown, even though the address of the self-hosted Agent Proxy (public beta) is in their environment variables. One cause is a `claude` binary that doesn't support the proxy and ignores the address. Check every place that `claude` runs, wrapper scripts and lifecycle hooks included. The versions required on these runners are Claude Code v2.1.352 or later and git 2.31 or later.